While building a dashboard that audits a chatbot's replies, an engineer sees an empty value for `stop_sequence`. He wants the dashboard to show whether the Claude API sent that field with an empty value or left it out altogether, and a simple `is None` check gives the same answer both times.

That is how the Anthropic Python SDK works: a documented response field reads as `None` when the API returned `null` and also when the API didn't return it. The response's `model_fields_set` settles the question. A field name that is absent from it marks a missing field.

```python
from anthropic import Anthropic

client = Anthropic()

response = client.messages.create(
    model="claude-opus-5-6",
    max_tokens=1024,
    messages=[{"role": "user", "content": "Hello"}],
)
if response.stop_sequence is None:
    if "stop_sequence" not in response.model_fields_set:
        print("field was not in the response")
    else:
        print("field was null")
```

When the name is present and the value is `None`, the field was null.